With orchestration mode switched off and no explicit request for a workflow, `claude-opus-5-6` is instructed to leave multiagent fan-out alone in Anthropic's Python example for the Claude API. Either of two things unlocks it. One is a user who asks outright, such as "run a workflow over this codebase." The other is a system message stating that the mode, a session-level switch, is active. No API parameter carries this restriction. It is plain text in the custom `Workflow` tool's description, where it is called the opt-in rule.